**Onboarding memo: reading your first Claude Tag events**

Welcome to the team. You will soon open the Activity Feed and see Claude Tag events whose names do not match the words we use every day. (We make many of these changes with the Claude Tag API, a beta for Claude Enterprise organizations only.) Three translations cover the names:

- An **agent** is a Slack channel or a Slack workspace.
- A **proxy profile** is a Claude Tag Bundle.
- A **proxy rule** is one of two things: a domain entry, or the hosts and paths that get a Bundle credential.

Start with agents. Setting up a channel writes a pair of events: `ccr_agent_created`, and `ccr_agent_slack_binding_created`, which ties the channel to its Slack IDs. Do not be surprised to find that pair behind a request that returned a channel setup error. The request set the channel up first, so both events were recorded. Later, each setting change on a channel or workspace shows up as `ccr_agent_updated`, and removal shows up as `ccr_agent_deleted`. The created, updated and deleted events all put the agent ID in `agent_id`, so filtering on that field gives you a channel's setup, edits and removal together.

Rule events take more care, because one name covers two subjects. For a domain entry, the mapping is direct:

| What happened to the entry | Event |
| --- | --- |
| Added | `ccr_agent_proxy_rule_created` |
| Changed | `ccr_agent_proxy_rule_updated` |
| Deleted | `ccr_agent_proxy_rule_deleted` |

In all three, `rule_id` is the domain entry's own `id`, and `injected_credential_id` is left unset. The same three event names also appear for credentials, so check which subject you are looking at before you describe a rule event to anyone as a domain change.